Kwame runs staff training at an insurance broker and is preparing a learning week. He asked IT to let employees use Claude while they are in Claude Academy, and the only reply so far is a thumbs-up emoji. His colleague in IT wants something firmer to send back.

The activity feed in the Claude API provides it. A call to `GET /v1/compliance/activities` returns `ClaudeOrganizationSettingsUpdated` activities, whose `updates` arrays describe each changed organization setting. The setting that lets members use Claude in Claude Academy appears under the `type` `claude_academy_inference_enabled`.

```json
{
  "type": "claude_academy_inference_enabled",
  "current_value": true,
  "previous_value": false
}
```

Reading the entry is a matter of comparing `previous_value` (before) with `current_value` (after). Each of the two fields is an optional boolean or null.